Component keys in a Claude Code `plugin.json`, such as `commands`, `hooks`, and `mcpServers`, all accept a path relative to the plugin root. Some accept more. `hooks`, `mcpServers`, `lspServers`, and `experimental.monitors` can hold inline configuration. `commands` can be an object map. `mcpServers` can also point to an MCP bundle by path or by URL.

```json
{
  "commands": "./custom/commands",
  "hooks": "./config/extra-hooks.json",
  "mcpServers": "./bundle.mcpb"
}
```